The Unreal Meeting SDK environment variables reference in the partner-built Zoom plugin (GitHub repository anthropics/knowledge-work-plugins) includes two notes on handling credentials. The first reads: "Keep signing logic outside Unreal client." The second reads: "Treat local config values as development-only and avoid committing secrets." These notes accompany a variable list in which `ZOOM_SDK_SECRET` is described as the server-side signing secret.